**Q: What are my options for internet access in a Claude Code cloud session?**

You have three. Every Claude Code cloud session runs in a cloud environment, and the environment dialog has a **Network access** field that sets one level for outbound connections:

* **None**: no outbound network access through the session's network.
* **Limited**: the default allowlist of package registries, GitHub, and cloud SDKs while **Allow package managers** is checked, plus any domains you list.
* **Full**: any domain.

A new environment starts at **Limited** with **Allow package managers** checked. Some traffic, such as GitHub through its separate proxy, takes a path outside the session's allowlist and works at every level. Organizations with the unified HIPAA configuration applied follow different rules, and **Full** can't be saved in their personal environments.